**Q: Zoom Video SDK JWT payload fields?**

The Next.js examples in the Zoom plugin, a partner-built Claude plugin in Anthropic's knowledge-work-plugins repository, build a payload with six fields:

```typescript
const payload = {
  app_key: process.env.ZOOM_SDK_KEY,
  tpc: topic,
  role_type: role || 1,
  version: 1,
  iat,
  exp,
};
```

`app_key` holds the value of the `ZOOM_SDK_KEY` environment variable. `tpc` is the session topic sent in the request. `role_type` is the requested role, and the expression `role || 1` makes it default to 1 when no role is supplied. `version` is fixed at 1. `iat` and `exp` are the token's issued-at and expiry times in Unix seconds. The App Router and Pages Router examples use this same payload.